The launch script of a Java claims-sorting batch job for a parcel insurer passes its Claude key as a JVM setting. On hosts that should use a token, the script's placeholder expands to nothing, and the old SDK took that blank as the key. The team patched around it with shell conditionals.

For `fromEnv()` in the Java SDK v3 (API version `2026-10-21`), the `anthropic.apiKey` and `anthropic.authToken` system properties count as the environment. An empty key or token, in a variable or a system property, counts as unset. In v2, `fromEnv()` used the empty value as the key or token.

```java
AnthropicClient client = AnthropicOkHttpClient.builder()
    .fromEnv()
    .build();
```

With a blank `anthropic.apiKey`, no other key and `ANTHROPIC_AUTH_TOKEN` set, v3 uses the token. This lookup happens only when no credential is set on the builder.